**`bundles.plugins` for Claude Tag (Anthropic TypeScript SDK, beta)**

`client.beta.organization.claudeTag.bundles.plugins` gives access to the plugins of a Claude Tag bundle. In the Anthropic TypeScript SDK this beta resource has exactly two methods, and both take `bundleID` followed by a params object. `retrieve` sends GET /v1/organizations/claude_tag/bundles/{bundle_id}/plugins, and `update` sends POST to the same path. The return type is `BetaClaudeTagBundlePlugins` in either case.

```typescript
const plugins = await client.beta.organization.claudeTag.bundles.plugins.retrieve(bundleID, { ...params });
const updated = await client.beta.organization.claudeTag.bundles.plugins.update(bundleID, { ...params });
```